Greeting-card verses from a print shop's Claude API generator now come back sooner, since the developer asked for shorter poems. The shop has no eval, meaning no repeatable test of answer quality, so the developer has been skimming a few new verses and trusting memory for the old ones.

A better cheap check is a side-by-side comparison. Take a sample of real customer requests, run each through the old setup and the new one, and read the paired outputs together. Problems such as a dropped recipient name are easier to spot that way.

The comparison has limits. Results checked like this keep the label "quality not checked", and they show a direction, such as "probably faster", without counting as a win. A win on this workload needs an eval showing that quality held, plus a measurement showing that the wait fell.